**Grafana rule-group and export endpoints**

`/api/v1/provisioning/folder/{folderUid}/rule-groups/{group}` addresses a whole alert rule group in Grafana, meaning a set of rules with a shared interval. `GET` reads the group and `PUT` writes it. A second provisioning route, `/api/v1/provisioning/alert-rules/export`, exports alert rules as YAML or HCL and takes the parameter `format=yaml`. Both appear in the grafana-api skill's endpoint reference in `anthropics/claude-tag-plugins`.

```
GET /api/v1/provisioning/folder/{folderUid}/rule-groups/{group}
PUT /api/v1/provisioning/folder/{folderUid}/rule-groups/{group}
GET /api/v1/provisioning/alert-rules/export?format=yaml
```